A business analyst at a wholesale food distributor has a week to brief her executives on AI that carries out tasks for a company. She needs reading that covers small and large setups alike and helps with choosing between them.

Anthropic's guide "Building effective AI agents" spans that ground. It examines AI agent implementations from single-agent systems, which handle focused tasks, to multi-agent architectures, which tackle complex, multi-domain challenges. It also presents real-world use cases across industries, explores architectural patterns and their trade-offs, and establishes frameworks for making informed implementation decisions. The analyst can draw examples from the use cases, explain the design options through the patterns and trade-offs, and give her executives the decision frameworks. Anthropic adds a caveat worth including in her briefing: the specific implementation depends on an organization's risk tolerance, resource constraints and readiness for autonomous systems.